**`client.beta.sessions.resources.create` isn't there in Python. Method name? (Claude Managed Agents)**

It is `add`. Session resources in Claude Managed Agents (beta) are attached with `client.beta.sessions.resources.add`, and that name is identical in the Python and TypeScript SDKs. Go spells it `client.Beta.Sessions.Resources.Add`. The habit of typing `create` comes from resources such as agents, environments, sessions and vaults, which do use `create` (or `New` in Go), but session resources are an exception. The other methods on them are `retrieve`, `update`, `list` and `delete`. Session resources are `delete`-only, so there is no `archive` method for them either.